**`jwt_issuer` and `domains` in SPIRE federation**

`jwt_issuer` is the SPIRE Server setting whose value becomes the `iss` claim in every JWT-SVID, the signed JWT that identifies a workload. `domains` is the list in the SPIRE OIDC Discovery Provider's configuration that determines which host serves the discovery document and the JSON Web Key Set. For Workload Identity Federation with the Claude API, the two must agree on one URL, and that URL is the one registered with Anthropic.

```text
# server.conf (inside the server block)
jwt_issuer = "https://oidc-discovery.prod.example.com"

# oidc-discovery-provider.conf
domains = ["oidc-discovery.prod.example.com"]
```